A small agency that builds meeting-notes software has the name of a pre-release Claude capability's header in hand, but autocomplete in their Java project lists nothing that matches. One engineer suggests forking the SDK to add the missing constant.

A fork is unnecessary. The Anthropic Java SDK represents beta headers, the strings that switch on beta features, with the class `AnthropicBeta`. It looks like an enum but is open, and its `of(String)` factory method accepts any string, including a header released after the installed SDK version:

```java
import com.anthropic.models.beta.AnthropicBeta;

AnthropicBeta beta = AnthropicBeta.of("some-new-beta-2026-01-01");
```

The agency swaps the placeholder for the real header name and passes the result to `.addBeta()` when building parameters for a call through `client.beta()`. Since `of(...)` is chiefly a stopgap, they plan to switch to the named constant once an SDK release defines it.